# How to Override One Member of the Computer Toolset

The computer toolset, `computer_toolset_20260801`, is a tool definition in the beta Claude Messages API (`POST /v1/messages`) that declares a family of computer use members, such as `screenshot` and `left_click`. These steps change one member and leave the others untouched.

**Step 1. Begin with the bare entry.**

```json
{"type": "computer_toolset_20260801"}
```

With nothing else specified, every member is enabled, including zoom. Adding `"configs": null` or `"configs": {}` gives an identical result, because the API treats an absent, null or empty `configs` as equivalent.

**Step 2. Find the member's key.** `configs` is keyed by member name, and seventeen keys exist. Grouped here for readability, they are:

- Clicks: `left_click`, `right_click`, `middle_click`, `double_click`, `triple_click`
- Other pointer members: `left_click_drag`, `left_mouse_down`, `left_mouse_up`, `mouse_move`, `cursor_position`, `scroll`
- Keyboard: `type`, `key`, `hold_key`
- Screen and timing: `screenshot`, `zoom`, `wait`

The `type` key inside `configs` names a member. It is a different field from the top-level `type` that identifies the toolset.

**Step 3. Write only the override that is needed.** To turn zoom off, set `configs.zoom.enabled`:

```json
{
  "type": "computer_toolset_20260801",
  "configs": {"zoom": {"enabled": false}}
}
```

The `enable_zoom` field of the single `computer_20251124` tool does not apply to a toolset.

**Step 4. Know what is served.** The model receives the family's tool with disabled members stripped from its schema. In this example zoom is gone from the schema, while the sixteen members with no key in `configs` continue with their defaults.